Data residency, the Claude Platform feature for choosing where inference runs and where data is stored, has three current constraints. Inference geo, the location where a model processes a request, can be only `"us"` or `"global"`. Workspace geo, which governs storage at rest and endpoint processing such as image transcoding and code execution, can be only `"us"`, and it is locked once the workspace has been created. Rate limits are shared across all geos, so US-only requests and globally routed requests draw on the same limits.